**Rule and exception: four pairs to memorize for the Compliance API**

Several error-handling rules of the Claude Compliance API hold in most cases but not in all. Each pair below gives the rule with its limit.

**Pair 1: a 400 Bad Request**
- Rule: repair the cause that the message names, then resend.
- Exception: the local session messages endpoint can answer 400 with `transcript_page_read_limit_exceeded` in `error.details.error_code`. A local session runs on a user's machine, unlike a remote session, which runs in the cloud. The code means that a transcript page of a very large session is too large to read. All parameters may be valid, and the same request should not go out again.

**Pair 2: the API is switched off**
- Rule: after an administrator turns the Compliance API off, each endpoint returns the 400 "Compliance API is not enabled for this organization" once more.
- Exception: a linked Claude Console organization with Enterprise Frontier Safeguards retains certain working endpoints while its parent organization's Compliance API is off.

**Pair 3: a 404 Not Found**
- Rule: when the message names a resource, take that resource out of the processing queue without retrying, as it was probably deleted or never existed.
- Exception: some 404s carry a different meaning, so removal is the usual step and not a universal one.

**Pair 4: a 502, 503, 504 or 529**
- Rule: treat these as transient and retry with exponential backoff.
- Exceptions: skip the retry when the `x-should-retry` header is `false`. Local sessions temporarily unavailable, a delete not run, and Security posture errors also depart from the rule. A 500 sits outside this group, and its retry depends on checking `x-should-retry` first.